Can one browser sign-in cover both staging and production? The engineer behind a museum audio-guide app hopes so. Her exhibit-narration agents live in two Claude Platform workspaces, and she keeps signing in again whenever she moves between them.

A single sign-in can't span both. The token that `ant auth login` issues in Anthropic's `ant` CLI is bound to one organization and at most one workspace, and the Claude API shows only the resources belonging to that workspace. The fit is named profiles, which are separately saved logins, with one profile per workspace:

```sh
ant auth login --profile museum-staging
ant auth login --profile museum-prod
```

Each login opens an organization and workspace picker in the browser, where she chooses the matching workspace. Afterwards, `ant --profile museum-prod models list` runs one command with the production login, and `ant auth status` shows which workspace is active.